**Q: I keep seeing CircleCI's "Chunk" mentioned alongside Claude. What is it?**

Chunk is an autonomous AI agent that CircleCI built with Claude. Its job is to identify and resolve maintenance issues related to CI/CD (continuous integration and continuous delivery) with minimal human intervention. CircleCI itself is a medium-sized software company in North America, and its CI/CD platform processes billions of jobs annually for teams at companies including Okta, Hinge and Hugging Face. The company created Chunk to tackle the growing maintenance burden that slows engineering teams down. Anthropic's customer case study, "How CircleCI built a code validation agent with Claude," describes the project.